**Who decides how long chat content stays fetchable?**

*Is there a fixed window on the Compliance API side? Planning how often to run our Claude Enterprise export.*

Your organization's retention policy sets the window. Chat, file and project content is retained for as long as that policy allows, so check it when choosing a schedule.

Hard-deleted chats cannot be retrieved at all. Hard deletion happens through the Compliance API itself, or after the organization's retention window expires. A user deleting a chat in claude.ai is a different case: that chat is still listed, with `deleted_at` populated and an empty `name`, and its messages come back without their content.